# Do and don't: day-to-day work with the Anthropic Terraform provider

**Provider releases**

* Do commit `.terraform.lock.hcl`. It holds the release that `terraform init` selected, which was the newest one at the time, and committing it keeps all machines on that release.
* Don't run `terraform init -upgrade` unless you intend to leave the recorded release.

**Workspace types**

* Do follow the `anthropic_beta_workspace` reference page on the Terraform Registry to convert an `anthropic_workspace` to that type.
* Don't try it with a `moved` block. Such a block changes an address, never a type, and the plan halts with `Unable to Move Resource State`.

**Encryption keys**

* Do create a new workspace when you need a different key.
* Don't plan to edit `provider_config` on an `anthropic_external_key` that is in use. After any workspace uses the key, that argument is fixed, and the workspace's key can't be detached or replaced.

**Imported vault credentials**

* Do fill in their secrets. Secrets can't be imported, and they belong in write-only arguments, recognizable by the `_wo` suffix.
* Don't leave `mcp_server_url` and `token_endpoint` as generated. URLs are sensitive, so the configuration that Terraform generates for an import sets both to `null`.

**Imported telemetry destinations**

* Do expect an `anthropic_beta_telemetry_destination` to keep the request headers that it sends to your observability platform, such as that platform's API key.
* Don't look for `headers_wo` in the generated configuration. The API never returns header values, so the argument is absent. To put the headers under Terraform's control, set `headers_wo` together with a new `headers_wo_version` in one apply.